**Sorting many hook scripts by function**

If a Claude Code plugin has many hook scripts, clear functional boundaries between them, or teams that specialize, the scripts can be grouped by what they are for. Folders like `security/`, `quality/` and `workflow/` go beneath `hooks/scripts/`, while a single `hooks.json` remains in `hooks/`. Anthropic's plugin-structure skill, in the plugin-dev plugin of anthropics/claude-plugins-official, recommends this layout for those conditions and calls it purpose-based organization.